**Q: MCP TypeScript SDK examples: which cover Hono, older session-based HTTP, and a full reference server?**

All of these are under `examples/` in the modelcontextprotocol/typescript-sdk repository, and each one is a runnable pair of server and client. For serving on Hono or another web-standard runtime, read `hono` and `bearer-auth-web`. Sessionful 2025-era HTTP deployments are demonstrated by `standalone-get` and `sse-polling`. If you want every server feature gathered in a single place, `todos-server` is the reference server that shows them all.